Deciding how to call the Claude API from Python starts with asking what you need in return. If the parsed reply is sufficient, a `Message` object does the job, and `client.messages.create(...)` supplies it. Headers and other metadata about the HTTP response call for the raw response, which the Anthropic Python SDK provides once you add `.with_raw_response` to the call chain.

```python
# Parsed Message
message = client.messages.create(...)

# Raw response with readable headers
raw = client.messages.with_raw_response.create(...)
```